`GET /v1/files?scope_id=$SESSION_ID` lists the files that an agent in Claude Managed Agents (beta) wrote to `/mnt/session/outputs/` during a session. The value of `scope_id` is the session's ID. Three headers go with the request: `x-api-key`, `anthropic-version: 2026-10-21` and `anthropic-beta: managed-agents-2026-04-01`. Listing is the step that comes before downloading those files.

```bash
curl "https://api.anthropic.com/v1/files?scope_id=$SESSION_ID" \
  -H "x-api-key: $ANTHROPIC_API_KEY" \
  -H "anthropic-version: 2026-10-21" \
  -H "anthropic-beta: managed-agents-2026-04-01"
```